After an hour of rechecking her configuration files, a freelance developer still can't attach long-term storage to an agent session on her own hardware. She is following the `docker-memory/` self-hosted sandbox demo in anthropics/claude-quickstarts, where a memory store is attached by adding a `--resource` flag to `ant beta:sessions create`. The request returns a 400 error:

```
resources are not supported with self-hosted environments
```

A self-hosted environment is a work queue that her host polls, with each claimed session running in its own sandbox. According to the demos' runbook, this error means her organization doesn't have memory on self-hosted environments enabled yet. The runbook says there is nothing to fix locally, so changing her Docker setup, `.env` file or command won't clear the error.